New hires at a logistics firm keep misreading the diagram of how a parcel moves from depot to doorstep. Anneke, who runs training, has tried numbering the arrows and adding captions, but she thinks people need to watch the steps happen in order.

Claude Motion is the match. Of the named kinds of artifacts that Claude makes, it is the one best for an animated explainer, chart or product walkthrough. An animated explainer of the parcel's route is that kind of work.

Claude Motion is in beta and is for Team and Enterprise plans, so Anneke's company needs to be on one of those. In a conversation she can ask, "Make a Claude Motion explainer of our parcel route from depot to delivery." Describing the animation without the name also works, because Claude picks the kind of artifact that fits the task.